**Which icon formats must an MCP client render?**

*I'm adding icon display for resource links in my MCP client. Can I support only SVG? It scales nicely.*

SVG alone is not enough. In the Model Context Protocol 2026-07-28 schema, a `ResourceLink` may have an optional `icons` field, inherited from `Resource`: a set of sized icons that the client can display in a user interface.

A client that supports rendering icons MUST handle at least `image/png` and `image/jpeg` (including `image/jpg`), both considered safe and universally compatible. It SHOULD additionally handle `image/svg+xml` and `image/webp`. SVG is scalable but requires security precautions, and WebP is a modern, efficient format.

Start with PNG and JPEG to meet the requirement, then add SVG and WebP to meet the recommendation.